**How to set up telemetry export in Claude for Government**

In Claude for Government, the settings that send Claude Desktop records to your own telemetry collector sit under Config > Compliance and telemetry. These steps follow the behavior introduced in the releases named.

1. **Find the setting.** Release 2026.08.28.1 added a search box to the Config page. Type part of a setting's name or description and it takes you to the setting.
2. **Enter the collector address in "Telemetry endpoint".** A breaking change in release 2026.09.02.1 made this setting refuse an address that products can't use, such as one that contains a password or a `?` query. An address saved earlier is checked only when you next change the setting.
3. **Choose the log volume.** "Application event level (Claude Desktop)", added in release 2026.08.24.1, decides how much of Claude Desktop's application event log goes to your collector.
4. **Add labels.** "Telemetry resource attributes (Claude Desktop)", added in the same release, puts your own labels on every record. Release 2026.09.02.1, in another breaking change, made it refuse any value longer than 255 bytes. A space or an accented letter counts as three or more bytes, so count bytes and not characters. Values saved earlier are checked only at the next change to the setting.
5. **Decide how long members can keep working.** Release 2026.08.28.1 added "Restart deadline for configuration changes" in the same Config group. It sets how long members can continue after a settings change before Claude Desktop requires the restart that applies it. It takes effect on Claude Desktop 1.40609.0 or later.